Every reply would be posted by both instances if two servers streamed the same session in the Chat SDK × Claude Managed Agents quickstart, since `src/managed-agents.ts` serializes turns only within a single process. Scaling out therefore requires pinning each conversation to one instance with sticky sessions on the conversation ID. Message deduplication has to span instances too, which means setting `REDIS_URL` and swapping `createMemoryState()` for `createRedisState()`.